**What happens when an MCP webhook subscription request is repeated**

Sending the same webhook subscription twice refreshes the existing one under the Model Context Protocol Events extension (SEP-3415, Final, created 2026-10-05). A matching key in the caller's scope gets its lifetime reset and its changeable fields overwritten. If nothing matches anymore, because of expiry or because a restart wiped the server's record, a new subscription is made from the `cursor` position in the request. This behavior is the idempotency of `events/subscribe`.